**`--auth-token-stdin` and its counterpart for API keys**

`--auth-token-stdin` lets `ant` v2.0.0, the Claude API CLI, take an authentication token from a pipe, and `--api-key-stdin` does the same for an API key. This suits a secret manager that prints the secret:

```bash
op read op://vault/anthropic/api-key | ant --api-key-stdin models list
```

Each flag reads standard input to the end. A command that uses one and also needs a request body must build that body from flags.